**Item by item or page by page: choosing how to read a Claude API list in Java**

Does the code care where one page of results stops and the next begins? If it only wants every message batch in turn, the Anthropic Java SDK can request further pages by itself, and the method for that is `autoPager()`. If the program wants to decide when each additional page is requested, it takes the page's contents from `items()` and advances on its own with `hasNextPage()` and `nextPage()`.

```java
BatchListPage page = client.messages().batches().list();

if (page.hasNextPage()) {
    page = page.nextPage(); // the application chooses when to advance
}
```